**I'm writing a parser for mouse calls from the `computer` toolset in the Claude Messages API. What fields should I expect on each call?**

Every mouse tool use block in the `computer` toolset has the same six fields. `type` is `"tool_use"`, which is also its default. `id` is a string matching `^[a-zA-Z0-9_-]+$`. `caller` says which party invoked the call. `input` is an object specific to the tool. `name` is the tool's name, and `toolset_name` is `"computer"`. In a `ComputerMouseMoveToolUseBlock`, for example, `name` is `"mouse_move"` and `input` is a `ComputerMouseMoveInput`. The block below shows four of the six fields, with `id` and `caller` left out:

```json
{
  "type": "tool_use",
  "input": { "coordinate": [400, 300] },
  "name": "mouse_move",
  "toolset_name": "computer"
}
```